A progress bar in a warehouse-robot monitoring console estimates pages to fetch as days divided by page size. It was accurate under the legacy Usage and Cost API, where `limit` counted time buckets per page. On the Usage and Cost Analytics API (beta), the bar reaches 100% while requests are still going out.

The unit of `limit` has changed to rows per page. It accepts 1 to 1,000 and defaults to 20. A week of daily usage grouped by workspace and model yields a row for every day, workspace and model combination that has data, so the page count can't be worked out from the calendar.

Setting `limit=1000` reduces the number of pages, and the client should keep paging until results run out. The SDK and the `ant` CLI fetch remaining pages as results are read, so there `limit` sets only the page size.